Text extracted from an attachment, plus its metadata, is as much of a file as an AI security server can get when it evaluates a prompt. Raw bytes of files and images are absent, which leaves content that exists only as an image, like a document screenshot, outside the inspection. A document may also appear only in part, limited to what Claude reads as text. These are current limitations of prompt frames in Inference hooks for Claude Enterprise organizations.